**How to offer an organization plugin library in a Claude Desktop 3P deployment**

A plugin marketplace is a source from which members install plugins. These steps use capabilities that Claude Desktop v1.37937.0 (2026-08-25) added for third-party (3P) deployments.

1. **Pick an authentication route for the marketplace.** If it is a `url` marketplace hosted on the same origin as your bootstrap server (the server that delivers the app's configuration), its entry in `allowedPluginMarketplaces` can use this value:

   ```
   credentialKind: "inferenceCredential"
   ```

   The app then fetches the marketplace with the sign-in that it already uses for its bootstrap configuration. The `allowedPluginMarketplaces` key was in beta when this option shipped.

2. **Use a credential helper for Bitbucket Data Center or GitLab deploy tokens.** The release began to accept helpers that return a username or `authtype=Bearer`, which let marketplaces hosted on Bitbucket Data Center, or protected by GitLab deploy tokens, authenticate.

3. **Decide whether members may add their own sources.** `userPluginMarketplacesEnabled` governs member-added marketplaces, and `userPluginUploadsEnabled` governs uploaded plugins. Turning one off hides the matching add option and refuses the add. Omitting the keys has no effect on behavior, so a restriction needs an explicit off value.

4. **Tell members where suggestions come from.** The same version added suggestions in chat for plugins and skills drawn from the organization's own library.